If a web form let visitors type a file ID that your backend then placed in a Claude Messages request, a visitor could name any file uploaded to that workspace, and the request could reference it. For this reason, IDs from untrusted sources must always be refused. The cause is workspace scoping in the Claude Files API: each `file_id` is usable by every request in the workspace of its upload.